Two results come out of the measured search for a Claude API workload, which weighs many latency changes on an eval. One is the best setup at no more than today's cost. The other is the best setup within the cost limit per task. In the last stage, both are re-run in a fresh pass, meaning a new interleaved run over the same tasks with the current setup included. The numbers from that fresh pass are the ones reported, and the user makes the decision.